**Do all the current Claude models think by default at the same intensity?**

No, there are differences in both thinking mode and default effort. All four current models use adaptive thinking, which lets the model decide how much to think, steered by the effort parameter. For three of them it is always on.

| Model | Thinking | Default effort (Claude API) |
| :-- | :-- | :-- |
| Claude Fable 5.2 | Adaptive, always on | `high` |
| Claude Opus 5.6 | Adaptive, always on | `medium` |
| Claude Sonnet 5.6 | Adaptive, always on | `medium` |
| Claude Haiku 5.5 | Adaptive | `medium` |

Claude Haiku 5.5 is the one whose adaptive thinking isn't marked always on, and Claude Fable 5.2 is the only one of the four whose effort defaults to `high`.